**Protecting a sensitive repository in Claude Code**

Work on sensitive code in Claude Code starts with reading every suggested change before granting approval. The repository should have permission settings specific to that project. For more isolation, either a dev container (development container) or the sandbox runtime can hold the entire Claude Code process in local mode. Permission settings also need a recurring audit, which is done by entering this command:

```
/permissions
```